`self.messages` is where the Python tutorial client for the Model Context Protocol (MCP) stores its conversation with Claude. The list persists from one query to the next, so follow-up questions work. Within a turn, the client runs every tool call that was requested and only then replies, putting all the results into one message:

```python
self.messages.append({"role": "assistant", "content": response.content})
self.messages.append({"role": "user", "content": tool_results})
```

Here `tool_results` holds one `tool_result` entry for each tool call of the turn.